# Worked example: from an unfamiliar repository to a fixed ticket in Claude Code

A developer has joined a team and opens its repository for the first time in Claude Code, Anthropic's coding agent. She wants to understand the project and then fix her first ticket.

## Getting oriented

Her first two inputs are a command and a question:

```
> /init
> give me a tour of this codebase — where's the entry point, how is it structured, what should I read first
```

The `/init` command scans the project and writes a file named `CLAUDE.md`, which summarizes the build commands, the architecture and the conventions. The second prompt returns a guided walkthrough of how the project is structured. The project context remains loaded for the rest of the session.

## Picking up a ticket

The next stage has a prerequisite. The issue tracker must be connected to Claude Code via MCP, an open standard, and that connection is a one-time configuration in `.mcp.json`. On this project the setup is already done, so she continues in the same conversation:

```
> what's the top-priority issue assigned to me?
> go ahead and fix it
```

Claude Code handles these two prompts in five steps:

1. It queries the issue tracker.
2. It reads the ticket.
3. It locates the relevant code.
4. It proposes a fix.
5. It runs the tests.

## Result

She finishes the session with a diff that she can review and the context she needs to close the ticket. Reading the ticket, implementing the fix and validating it all took place in one conversation, and she did not switch tools along the way.